**An unfamiliar button and a flat answer**

On her first afternoon with Claude, a librarian sees a control that she doesn't recognize, and her request for a reading-program flyer comes back generic. She is about to search online for help with both.

Claude can help troubleshoot Claude itself. Because Claude reads images, she can drop in a screenshot of any Claude screen and ask what the control does. For a feature that she can name, a direct question works: "What does Research do, and when would I use it instead of web search?"

The flat flyer calls for a sharper prompt, and Claude can write one. She types, "Ask me questions about what I'm trying to do, then write me a better prompt." After answering the questions, she has an improved prompt to use for the flyer.